**I'm on the infra side and have never used claude.ai connectors. How does someone exercise our Claude Enterprise MCP tunnel end to end?**

Pair up with a member of your organization. In claude.ai, the member opens their connector settings, finds the connector, and clicks **Connect** to sign in. They then ask Claude to use one of the connector's tools. Your part is reading the `mcp-proxy` log within 2 minutes of that call and looking for its `request completed` line. When the tunnel runs on several clusters or hosts, any connected tunnel client can receive a request. So read the log on each, and have the member repeat the call until each one shows a new line, unless the procedure you're following names the install to test.